# Four mistaken assumptions about Claude Managed Agents agents

Claude Managed Agents (beta) stores each agent as a versioned configuration that sessions run from. Each assumption below sounds reasonable, and each is false.

**"The geo pin was accepted, so it will keep working."** An `inference_geo` pin, set in the agent's `model` object, is validated more than once. The API compares it with the workspace's `allowed_inference_geos` list when the pin is set, again at session creation, and again on every turn. After a list change that excludes the pin, the agent can't start new sessions and its running sessions refuse further turns. Workspaces depend on these checks for compliance and data residency, so earlier approval doesn't count.

**"Only the top-level agent's pin matters."** A `multiagent` configuration lets an agent hand work to others, and its `subagents` and `workflows` settings each hold a `predefined_agents` list. Two arrangements are valid: the agent and every listed agent share one geo, or all of them are unpinned. Mixing `"us"` and `"global"` among them is not allowed.

**"An update that matches the stored values can't conflict."** The optional `version` field, when supplied, must be 1 or higher and must equal the agent's current version. An outdated number yields a 409 regardless of whether the other fields would change anything. Read the agent again, then retry.

**"Resending the tools I read leaves their permissions alone."** That holds only if each custom tool's `permission_policy` is still in the request. On an update to an agent or to a session, a custom tool sent without the field goes back to the `always_allow` policy. Code that reads tools and sends them back should inspect the outgoing request for `permission_policy` (`permissionPolicy` in Java and PHP, `PermissionPolicy` in C# and Go).